The Azure platform hosting a workload decides how it gets the Microsoft Entra token that it exchanges for Claude API access. What Anthropic receives does not change: the issuer is specific to your tenant, and `sub` and `oid` hold the object ID of the managed identity. If the workload runs on Azure Kubernetes Service, choose Entra Workload Identity. If it runs on Functions, Container Apps, App Service, a VM or a VM Scale Set, choose a managed identity.